**Nested message objects for new metadata fields**

To stay forwards-compatible while new metadata fields were being introduced, Claude Code switched the JSON it returned from `--print` to nested message objects on May 17, 2025. The release notes marked this as a breaking change. That day's update also brought a debug mode started with `--debug`, an environment variable called `CLAUDE_CODE_API_KEY_HELPER_TTL_MS`, and a setting called `settings.cleanupPeriodDays`. All four items shipped in version 0.2.117.